The IHME GBD connector gives Claude access to the Institute for Health Metrics and Evaluation's Global Burden of Disease (GBD) study. Its Claude marketplace page lists sixteen tools whose names start with "get", shown here in the alphabetical order that the page uses:

```
get_actual_vs_expected
get_cause_burden
get_cause_trend
get_child_mortality_trend
get_etiology
get_fertility
get_hale
get_impairment
get_injury_burden
get_le_decomposition
get_life_expectancy
get_mmr
get_mortality_probability
get_multi_location_trend
get_percent_change
get_population
```